**I copied the `handler(email, context)` signature into my label listener in the email-agent demo. Every email event passes an `Email`, right?**

Not this one. In the email-agent demo from anthropics/claude-agent-sdk-demos, a listener is a TypeScript script that runs on an event, and `email_labeled` fires when a label is added to an email. Its handler receives a wrapper object, `{ email: Email, label: string }`, followed by the `ListenerContext`.

Change the signature to match:

```typescript
export async function handler(
  data: { email: Email, label: string },
  context: ListenerContext
): Promise<void> {
  await context.notify(`${data.label}: ${data.email.subject}`);
}
```

The message is reached through `data.email`, and the label that was just added is `data.label`. The plain `Email` first argument belongs to `email_received`, `email_sent`, `email_starred` and `email_archived`.